AWS advises signing requests with temporary AWS credentials whenever possible, and that advice places one way of authenticating to Claude in Amazon Bedrock at the bottom: the bearer token, which involves no request signing. Two other paths are available on the `bedrock-mantle` endpoint. One is IAM assumed roles, and the other, which is the recommended choice, is a Bedrock service role.